Two length limits apply when labeling a new environment in the Claude API (beta). The label that people read must be between 1 and 256 characters long, so it cannot be empty; it goes in `name`. Longer explanatory text may run up to 1024 characters and can be skipped; it goes in `description`. For custom string key-value pairs there is a third, optional field called `metadata`. All three belong in the body of a Create Environment request, `POST /v1/environments`.

```json
{
  "name": "node-tools",
  "description": "Node.js environment.",
  "metadata": {"owner": "web"}
}
```